**FAQ: Managed Agents and classifier refusals outside the Claude API**

*What is a classifier refusal?*
Safety classifiers check requests and responses. When one declines a request, the result is a refusal, which is a normal response with no answer or only part of one. Classifier refusals are always on in the Messages API and in Managed Agents, on the models listed for each.

*Which cloud platform lists Managed Agents for this feature?*
Claude Platform on AWS does, and the status there is beta. Apart from the Claude API itself, it is the only one. Amazon Bedrock, Amazon Bedrock (bedrock-runtime), Claude Models on Google Cloud and Microsoft Foundry list classifier refusals for the Messages API only.

*Which models does the beta cover on Claude Platform on AWS?*
It covers nine: Claude Fable 5.2, Claude Fable 5.1, Claude Fable 5, Claude Opus 5.6, Claude Opus 5.5, Claude Opus 5, Claude Sonnet 5.6, Claude Sonnet 5.5 and Claude Haiku 5.5.

*My app on Claude Platform on AWS also calls the Messages API directly. Is that model list different?*
No. The same nine models are listed for the Messages API on Claude Platform on AWS. Only the status differs: Available for the Messages API, beta for Managed Agents.

*Is any Claude Mythos model included?*
None is. On Claude Platform on AWS, classifier refusals aren't listed for Claude Mythos 5.2, Claude Mythos 5.1 or Claude Mythos 5, through either API.